A voided Airwallex invoice still reports its payment status as `UNPAID`, so filtering on payment status alone would leave `VOIDED` invoices in the results. Adding `status: FINALIZED` alongside `payment_status: UNPAID` removes them. Both filters are applied to `list_billing_invoices` by invoice-chase, a skill in Anthropic's Small Business plugin. The rows that come back hold these fields, the last being the pay page for the reminder:

```
amount_due, currency, due_at, days_until_due,
billing_customer_id, hosted_url
```